**Q: A customer's Enterprise Frontier Safeguards status reads `active` in Claude's User Profiles API. That means all the program's features are approved for them, yes?**

It doesn't. On a `UserProfileEfsProgram` object, the `status` field (type `UserProfileProgramStatus`) records Anthropic's decision on the entity that the profile represents. It is `pending` while the decision is awaited, `active` once Anthropic has approved the entity for Enterprise Frontier Safeguards, and `rejected` once Anthropic has declined or has removed the entity from the program.

An `active` status does not mean that any one feature is approved. To find out about a particular feature, such as `cmek` (customer-managed encryption keys), read its entry in the `features` map.